**Worked example: changing the preconditions of a TestDino manual case**

A tester asks Claude to change the preconditions of a manual login case in TestDino. The project's `projectId` is already known. The request falls under `testdino-manual-tests`, a skill in the TestDino plugin in the anthropics/claude-plugins-community GitHub repository, which names updating preconditions or steps as a good request. Its other good requests are creating a manual test case, listing the manual cases in a suite and creating a new manual test suite.

**Find the suite.** If it is unclear which suite is meant, the skill's preferred flow points to `list_manual_test_suites`.

**Inspect the case.** The flow then calls for `list_manual_test_cases` or `get_manual_test_case` to look at existing cases. The skill records the common filters from the TestDino docs: search, suite, status, priority, severity, type, layer, behavior, automation status, tags and flaky flag. For this request, search and suite match what the tester has described.

**Edit.** The last step uses one of three tools: `create_manual_test_case`, `update_manual_test_case` or `create_manual_test_suite`. Because the case already exists, `update_manual_test_case` fits.

**Decide what to send.** The skill tells Claude to "preserve existing fields on updates by sending only the fields that should change." The tester asked only for new preconditions, so the preconditions are the one field to change. The steps, postconditions and tags are left out of the update so that their current values are preserved.